# Exercise: judging an upload from its file frame

A member uploads `q2-report.docx` at a Claude Enterprise organization that uses Inference hooks with **Check files** on (file checks are in beta). The AI security server receives a frame, abridged here:

```json
{
  "type": "file",
  "request_id": "req_def456",
  "session_id": "22222222-2222-2222-2222-222222222222",
  "file": {
    "file_name": "q2-report.docx",
    "media_type": "application/vnd.openxmlformats-officedocument.wordprocessingml.document",
    "size_bytes": 48213,
    "sensitivity_labels": {
      "type": "found",
      "labels": [
        {
          "type": "mip",
          "label_id": "33333333-3333-3333-3333-333333333333",
          "entra_tenant_id": "44444444-4444-4444-4444-444444444444"
        }
      ]
    },
    "content": {"type": "not_sent", "reason": "not_enabled"}
  }
}
```

**1. Has Claude seen the file?** No. For uploads a file check covers, the frame goes out before storage and before the file reaches Claude. It uses the usual endpoint, headers, and signature, and one verdict settles that upload.

**2. Did abridging remove `messages`?** No. File frames have neither `messages` nor `model`.

**3. Why is the document absent?** **Send file content** is off, which `content` reports. That object and `sensitivity_labels`, the outcome of Anthropic's search for labels, are in every `file` object.

**4. How far can the metadata be trusted?** The name came from the caller or was set by the upload route. Long names can be cut, usually with the extension kept, which makes the characters before it unreliable. The `media_type` is best effort: bytes first where possible, the caller's claim next, and `application/octet-stream` when neither gives a type. The size may be caller-reported, or `null` if unknown at send time.

**5. May a rule key on `session_id`?** It shouldn't. The app supplied that identifier (it is `null` without a session), and it doesn't show that the conversation exists or is this member's.

**6. Could Test connection have produced this request?** No, **Test connection** sends no file frame.